`--org` tells `axt-verify` whose Access Transparency transparency log (beta) it is checking. From the organization UUID given there, the verifier derives the log's origin string, which has the form `axt.anthropic.com/<your organization UUID>`. Any checkpoint, meaning a signed statement of the log's state, is rejected if its origin line differs from that string. Copy the UUID from the Claude Console. Do not read it out of the Compliance API responses that you are in the middle of verifying.

```bash
axt-verify --org 25f6429a-3293-49bf-afed-cb312911554b \
  --state /var/lib/axt-verify/25f6429a-3293-49bf-afed-cb312911554b.state \
  run
```